**Told to cut spend by Friday: what to change first**

Lin runs a tutoring app on the Claude API, and her manager suggests swapping in a smaller model today. It is the easiest change available, and it is the one that should come last.

Cost levers on the Claude API have a sensible order, set by how much each risks quality:

1. **Prompt caching** goes first and stays on. It reuses tokens instead of reprocessing them, so it changes only the price of tokens she already sends.
2. **Input, loop and output management** come next. These change what the model sees or keeps, and they cost quality only when overshot.
3. **Effort and model selection** go last, because they change what the model can do.

Before picking levers, Lin should work out where a task's tokens actually go, and check each change against an eval of her own test cases.